**Code review: a dream request with two problems**

This Python snippet starts a dream, the Claude Managed Agents job (research preview, Claude API) that reorganizes a memory store using past session transcripts.

```python
dream = client.beta.dreams.create(
    inputs=[
        {"type": "memory_store", "memory_store_id": store_id},
        {"type": "sessions", "session_ids": [session_a, session_b]},
    ],
    model="claude-opus-5-6",
    instructions="Fix the count in section Z.",
)
output = dream.outputs[0]
```

**What is right.** The call shape is correct. `inputs` has one `memory_store` entry with a `memory_store_id` and one `sessions` entry with `session_ids`. The model `claude-opus-5-6` is supported for dreams and will run the pipeline.

**Problem 1: the instructions.** The text targets a specific line. Dreaming is a synthesis pass over the store and the transcripts, so line-level commands, including "change sentence X to Y," generally have no effect. Either drop the argument, which is optional, or give it high-level guidance:

```python
instructions="Focus on coding-style preferences; ignore one-off debugging notes.",
```

Correct the count afterward by calling the Memory Stores API directly on the output store.

**Problem 2: the last line.** It reads `outputs` too early. A newly created dream comes back with `status: "pending"` and an empty `outputs` array, so no first element exists. The output store's ID is added shortly after the dream starts `running`, once the workflow has cloned the input store. Checking for `running` alone is not enough either, because a running dream can show an empty array for a short while. The code should confirm that `outputs` has an entry before using it.